**A 400 error after attaching a file or repository to a self-hosted session**

If a Claude Managed Agents (beta) session comes back with a 400 error after you add a `file` or `github_repository` resource, check whether its environment is self-hosted, meaning tools execute on your own infrastructure. Those two resource types aren't supported there, and the rule covers scheduled deployments that target the environment as well. The one type that self-hosted sandboxes do support is `memory_store`.